**Q: My manager expects a quality jump from prompt tuning on our Claude API summarizer, but the starting configuration sits at 97% on the eval. What should I tell her before we begin?**

Tell her now that this eval has almost no headroom. At a baseline of roughly 95% or higher, an eval cannot discriminate between systems at the top, so a better prompt has little room to show up in the score.

Hillclimbing, which means iterating on a prompt or configuration against the eval, will mostly move cost or latency in that situation. A cheaper or faster configuration at the same score can still be a useful result. Say so in advance, so that nobody expects a quality gain the eval cannot measure.